A photographer's portfolio folder holds a symlink to her archive drive. The captioning tool she is building lets Claude Opus 5.6 choose where each caption file goes, and her code joins that name to the folder and writes.

A path in tool input from the Claude API is untrusted model output. It can leave the project through `..`, an absolute path or a symlink, and schema validation checks none of these. In Python, resolve the path first and then test containment:

```python
ROOT = Path.cwd().resolve()

target = (ROOT / args["path"]).resolve()
if not target.is_relative_to(ROOT):
    tool_results.append({"type": "tool_result", "tool_use_id": block.id,
                         "is_error": True,
                         "content": "path escapes the project root"})
    continue
tool_results.append({"type": "tool_result", "tool_use_id": block.id,
                     "content": run_tool(block.name, {**args, "path": str(target)})})
```

`run_tool` is her own dispatcher and `args` is `block.input`. On success the tool receives the resolved `str(target)`.